A 300 MB upload is sitting in the queue of a patent-drawing search tool, and the developer wants to know which Claude endpoint could accept a request that big before wiring anything up.

The first-party Claude API sets a maximum request size per endpoint:

| Endpoint | Maximum |
| --- | --- |
| Files API | 500 MB |
| Message Batches API | 256 MB |
| Messages, Token Counting | 128 MB |
| Sessions, Agents, Environments (beta) | 32 MB |

At 300 MB, only the Files API (`POST /v1/files`) has room. It uploads and manages files for use across multiple API calls. A request of that size to any of the other endpoints would come back as HTTP 413 with the error `request_too_large`. These figures are the ones the first-party API enforces, and cloud platforms that offer Claude publish request size limits of their own.